A construction-estimating product has a Python job with a hand-written timer that trades the machine's identity token for admin access and renews it. The timer is buggy, and the developer would like to delete it.

He can. With Workload Identity Federation on Claude Platform, the Anthropic SDK and the `ant` CLI perform the token exchange for an `org:admin` workload. The client exchanges the identity token on the first request. Before the resulting access token expires, it rereads the identity token and exchanges again.

He sets the federation environment variables, including `ANTHROPIC_FEDERATION_RULE_ID` and `ANTHROPIC_IDENTITY_TOKEN_FILE`, and constructs the Python client with no arguments, exactly as for inference:

```python
import anthropic

client = anthropic.Anthropic()
```

The SDK also accepts the same settings as explicit constructor arguments.